**Claude Code v2.1.347 and company root certificates**

Claude Code v2.1.347 checks company root certificates more strictly. For operators of self-hosted environments (public beta, Team and Enterprise plans), the effect can appear when the test runner, the single runner updated ahead of the fleet, fails to register after the update. The remedy is to get the certificate reissued and replace the old copy with the new one. Do this before updating the other runners.